**Troubleshooting: canceling a Message Batch in the Claude API**

These entries cover the beta endpoint `POST /v1/messages/batches/{message_batch_id}/cancel`, which cancels a Message Batch, a group of requests submitted through the Message Batches API.

*Requests kept finishing after the cancel call.* Initiating cancellation puts the batch in the `canceling` state. Before the cancellation is finalized, the system may complete requests that are in progress and non-interruptible, so completions during this period are expected.

*The `canceled` count is 0.* A cancel call does not guarantee that any request gets canceled. When the requests were non-interruptible, the cancellation may leave no canceled requests.

*The count is known, but not which requests it covers.* The `request_counts` object holds only totals, under the keys `canceled`, `errored`, `expired`, `processing` and `succeeded`. To learn exactly which requests were canceled, go through the batch's individual results. The example cancel response includes a `results_url` shaped like `https://api.anthropic.com/v1/messages/batches/{message_batch_id}/results`.

*The call returned HTTP 400.* Read `error.details.error_code` in the response body. The cancel endpoint has two listed codes, and both use status 400:

| `error.details.error_code` | HTTP status |
|---|---|
| `claude_code_key_creator_not_member` | 400 |
| `organization_on_hold` | 400 |

Because the status is the same, only the code tells the two apart. The general HTTP errors that any Claude API method can return are also possible here, so a failure will not always carry one of these codes.